MagicSchool was founded by Adeel Khan, a career teacher. The platform, an AI copilot for K-12 educators and students that uses Claude, helps teachers save time on administrative tasks and prep work so that they can focus on interacting with students. Khan points to teacher burnout as the problem it tackles, saying in Anthropic's case study that "educators experience burnout at higher rates than any other profession."